**Telling the chart's digest from the image digests**

Three digests were listed for the Claude Enterprise MCP tunnel stack release of December 15, 2026. Two begin with `sha256:c` and belong to images. The remaining one is not an image digest:

```text
sha256:0a37c8cdadc366611c92db24d0c13bb616484d036acf7454b1d275fe9d92aa17
```

It identified the Helm chart shipped in release 3.0.0, which was the chart named `tunnel` at version `3.0.0`.